**Q: I'm curious how you would rescue a project that hinges on finding something you might never pin down. The bio-research plugin has a kidney therapy case like that. How is it handled?**

Anthropic's risk assessment skill applies three fixes to its example of a bacterial therapy for chronic kidney disease, where the risky assumption is that the key uremic toxins behind the effects can be determined. The team concentrates on the known lead toxins, IS and PCS, rather than trying to discover new ones. A parallel track is added to test multiple toxin candidates. Finally, the study is designed so that learning the toxin's identity is itself the outcome, which gives the project multiple success paths.